**Decision Guide: Does Pushwoosh ManyMoney Fit the Task?**

Pushwoosh ManyMoney is listed as a plugin in the Claude marketplace. The questions below compare common needs with what its listing states.

**Is the work in a Pushwoosh project?** The plugin exists to connect an AI client to the user's Pushwoosh project. With that connection in place, natural-language prompts are the means of planning, building, launching and analyzing cross-channel messaging. A team that wants to run those stages by prompt matches the plugin's stated purpose.

**Does the task involve project administration?** It can. Pushwoosh ManyMoney manages Pushwoosh apps, API tokens and access, so it is relevant to administrative tasks as well as to marketing ones.

**Does the task involve an integration?** Integration management is also within scope. Stripe, Meta, Segment and Shopify are the four integrations named, and they are given as examples.

**Whose permissions apply?** According to the listing, every action runs under the user's own Pushwoosh permissions. The permissions of the person prompting are therefore the ones to check before planning a task.

**Does the task require sending a live message from the chat?** Here the plugin is not a fit. Although launching is among the activities it describes, the listing states that sending live messages is intentionally not exposed. The omission is deliberate, and the reason given is the prevention of accidental broadcasts.